Years ago, someone at a window-cleaning company wrote a one-line Python extractor, and it now handles job prices that Claude Sonnet 5.5 returns as JSON requested in the prompt:

```python
payload = text[text.find("{"):text.rfind("}") + 1]
```

It fails on a small share of replies. Claude Sonnet 5.5 occasionally writes a draft before its final JSON, and a range from the first `{` to the last `}` includes both.

The safer method parses values one by one. Reading only `text` blocks, try a parse at each `{` or `[`, skip to the end of whatever parses, and keep the last value. Then confirm that the expected fields are present, and retry once if they aren't. A response with `stop_reason` `"max_tokens"` counts as failed. In testing, this approach made nearly every response usable without changing accuracy. Structured outputs, which return schema-matched JSON, avoid the parsing where they are available.